**`BetaSkillVersion`**

`BetaSkillVersion` is the object returned by Get Skill Version, an endpoint in the Claude API's beta Skills API. An example 200 response has six fields: `id`, `created_at`, `description`, `name`, `skill_id` and `type`. In it, `created_at` holds a timestamp and `type` is `"skill_version"`.

```json
{
  "id": "id",
  "created_at": "2024-10-30T23:58:27.427722Z",
  "description": "description",
  "name": "name",
  "skill_id": "skill_01JAbcdefghijklmnopqrstuvw",
  "type": "skill_version"
}
```